**The recorded Secret name in an MCP tunnel token replacement**

The recorded name is the value that `tunnel.connectTokenSecret` held in your Helm values before you set the name of the new Secret there. It identifies what to clean up at the end of a connect token replacement for a Claude Enterprise MCP tunnel. Wait for the Owner to revoke the old token. Then go to every cluster that has a new Secret and delete the Secret carrying the name you recorded.